Setting up a Zoom app for a product team, an IT administrator has to decide which permissions to request so that the team can list its shared boards and fetch one of them. The partner-built Zoom plugin for Claude, in the anthropics/knowledge-work-plugins repository, addresses this in its Whiteboard MCP reference. Listing and fetching correspond to the Zoom Whiteboard MCP tools `list_whiteboards` and `get_a_whiteboard`, and for these tools the required user OAuth scope set includes two scopes:

```text
whiteboard:read:list_whiteboards
whiteboard:read:whiteboard
```

A scope is a named permission carried by an OAuth access token. The administrator requests both for a user OAuth token, because user OAuth with Whiteboard scopes was the path that the reference reports as verified to work for these two tools.